A localization engineer finds that a borrowed open-source component handles one of her users' languages poorly, and she can't get it fixed. What changes when a team owns such code? Anthropic's customer story about Wiz describes one outcome. After migrating the Python PDF library pypdf to Go with Claude Code, Wiz's Data Security Posture Management (DSPM) team had full ownership of its PDF parsing for the first time. Issues that were previously unfixable in the open-source library, such as inadequate Hebrew language support, could now be patched directly. The team also consolidated fragmented implementations into a single codebase that runs consistently across CLI tools, cloud buckets, and virtual machines. For Wiz's customers, the story says, this means consistent, faster scanning results regardless of where their files live.